**Daily brief (Claude Managed Agents quickstart)**

Daily brief is a quickstart in the `managed-agents` folder of Anthropic's GitHub repository `anthropics/claude-quickstarts`. It is an agent that briefs one person every weekday morning. The agent reads that person's Slack channels and GitHub pull requests, works out which items the person would act on today, and posts a single short brief to a Slack channel. Its README describes it as "a scheduled agent that tells you what changed."